One certification held and a second in progress: that was the status Anthropic reported on April 30, 2026 for Kepler, a startup that built a trust and verification layer for AI in financial services. SOC 2 Type II was the certification already obtained, while ISO 27001 was still underway. Anthropic published the status in "How Kepler built verifiable AI for financial services with Claude", which describes the company's product, Kepler Finance.